A fintech team built an internal reporting server without any login, reasoning that it sat on a private network. They now want analysts to use it from claude.ai, and the lead developer expects the new connection to check who is calling.

It won't. A Claude Enterprise MCP tunnel carries Claude's requests to a private Model Context Protocol (MCP) server, but it performs no authentication of callers. That job stays with the servers, and the recommended practice is to require OAuth authentication on every MCP server behind the tunnel. The team should add that requirement to the reporting server.

The team's authorization server, the system that handles OAuth sign-in, may also be reachable only from inside the network. In that case the team can set up OAuth sign-in through the tunnel.